**How to run a Managed Agents coding agent without web tools and watch it in the Console (TypeScript)**

This procedure creates a Claude Managed Agents agent with web fetch and web search switched off, starts a session, and prints a link to the live view.

1. Define the tools on the agent. An `agent_toolset_20260401` entry accepts `default_config` for the toolset's defaults and a `configs` list for settings on individual tools, each identified by `name`.

```ts
const agent = await client.beta.agents.create({
  name: "Coding Assistant",
  model: "claude-opus-5-6",
  system: "You are a helpful coding agent.",
  tools: [
    {
      type: "agent_toolset_20260401",
      default_config: { permission_policy: { type: "auto" } },
      configs: [
        { name: "web_fetch", enabled: false },
        { name: "web_search", enabled: false },
      ],
    },
  ],
});
```

2. Start a session, which is one run of the agent in an existing environment. Give it a `title`, the readable name that shows up in logs and dashboards. Key-value pairs of your own can go in the optional `metadata` object.

```ts
const session = await client.beta.sessions.create({
  agent: agent.id,
  environment_id: environmentId,
  async_tools: { type: "enabled" },
  title: "Hello World Session",
});
```

3. Print the Console link so that you can click through to the session UI rather than parse the event stream during development.

```ts
console.log(
  `https://platform.claude.com/workspaces/${workspace}/agents/sessions/${session.id}`,
);
```

Here `workspace` is a value you supply. Set it to `default` only if the API key belongs to your organization's Default workspace. For any other workspace, use its ID, copied from the Console URL bar or stored as a config value, because the session response does not contain it.